Three APIs deal with variable logs in Zoom Contact Center: List variable logs, Get a variable log and Delete a variable log. None of them is listed under the classic OAuth scopes for variables and variable groups in the Zoom plugin's `classic-scopes.md` reference (anthropics/knowledge-work-plugins repository). Logs have scopes of their own. Deletion is the only API under `contact_center_variable_log:write:admin`, and the two read APIs belong to `contact_center_variable_log:read:admin`.